**Organization spend limit on Claude Enterprise plans billed through AWS Marketplace**

The organization spend limit is the maximum spend for all usage across a Claude Enterprise organization. On a plan billed through AWS Marketplace, a new organization may not yet be able to raise this limit or remove it. Lowering it remains possible. To ask for a higher limit, contact support: select your name, then "Help," then "Get help."